After a meetup talk about scripting Claude's behavior across Slack channels, a developer at a craft brewery group wants the same for her taproom teams, who currently edit each channel by hand.

What she saw was the Claude Tag API. Claude Tag is Claude working as a teammate in Slack, and the API lets an organization's own systems change and audit its settings. Whether she can use it depends on two questions. First, is the brewery a Claude Enterprise organization? The API is in beta, and no other kind of organization has access. Second, does it have a restricted compliance configuration, such as zero data retention? If so, it may send nothing but `GET` and `DELETE` requests. An eligible organization includes the beta header value `experimental-claude-tag-2026-10-21` in every request, which the SDK and the `ant` CLI add automatically.